New files are the rule when a compromised Claude Enterprise MCP tunnel had the banner "This is a beta tunnel." What "new" means depends on the install:

- **Helm:** Start from a new `values.yaml`. Chart 3 refuses the values and images of chart 2, the research preview's chart.
- **Docker Compose:** Use a new directory. The old `.env` can hold the old token or key.

The old Helm values and the old Docker Compose directory aren't reused for the replacement tunnel.